A transformation office at an insurer has spent years refining its own migration templates and rules of thumb, and its lead doesn't want an AI tool to ignore them in favor of a generic method. Tessera AI, powered by Claude and listed on the Claude Marketplace, calls its answer "Bring your own playbook." The customer's templates and best practices guide every agent in the platform, so the work follows the company's way of doing things. Those agents run in an instance isolated to that company. For the transformation lead, this means the team's existing templates become the guidance that Tessera's agents work from, across every agent and not only a few.